Priya runs IT operations at a consulting firm and labels each Claude project with a cost center and a client name. When a project moves to a new cost center, she assumes she has to read every label, rebuild the full set, and send it all back so that nothing gets wiped.

The Update Project Tags endpoint of the Claude Admin API (in beta for eligible Claude Enterprise organizations) makes that unnecessary. Its address is `POST /v1/organizations/apps/projects/{claude_project_id}/tags`, and it sets or removes tags by merging her changes into the tags the project already has. A tag key she leaves out of the request keeps its value.

To change only the cost center, she sends:

```json
{"tags": {"cost_center": "cc-204"}}
```

The client tag stays exactly as it was, since the request never names it.